The top-level `system` prompt of a Claude API conversation should be rendered once, at the start, and its bytes saved alongside the transcript. On models with preserved thinking (Claude Fable 5.2, Claude Mythos 5.2, Claude Fable 5.1, Claude Mythos 5.1, Opus 5.5+, Sonnet 5.5+ and Claude Haiku 5.5), each `thinking` block's `signature` records the system prompt that preceded it, and the API requires a match when the block is replayed. Every later request therefore sends the saved bytes, not the current turn's rendering, even after a restart, a deploy, a template update or a new client version.